**What qualifies as `P0` under the MCP SDK tier rules**

`P0`, the critical priority label in Model Context Protocol (MCP) SDK repositories, has a two-part definition. An issue qualifies if it is a security vulnerability with a CVSS score of 7.0 or higher, where CVSS is the score rating the vulnerability's severity and that range means High or Critical. An issue also qualifies if it is a core functionality failure that prevents basic MCP operations. Meeting either condition is enough, and the label goes only on actionable issues.